**Q: Blackthorn Forge MCP: how does it authenticate, and how many tools does Claude get?**

Blackthorn Forge MCP connects to Salesforce with OAuth 2.0 + PKCE. OAuth 2.0 is a standard for authorizing access, and PKCE is an extension of it. On tool count, Blackthorn's listing in the Claude marketplace gives two figures. The body of the listing says that once you connect, Claude gets 94 tools across the event lifecycle, covering areas such as reporting, events, attendees, forms and email. The headline description of the same listing says "over 100 available tools." Both numbers are Blackthorn's own, and the listing does not explain why they differ.